After every failed call to Claude, a Ruby app that writes real-time captions for a chess tournament pauses for a fixed number of seconds chosen by its developer, who wonders what the right number is.

The Anthropic Ruby SDK makes that guess unnecessary, because it retries by itself (up to two times by default) and reads two response headers while doing so. The first, `x-should-retry`, answers whether to try again: when it is present, with `true` or `false`, the SDK follows it in place of the status code. The second, `retry-after`, answers how long to wait: the SDK pauses between attempts for as long as the header says. If `retry-after` doesn't set the wait, the SDK uses a short exponential backoff, meaning the pauses grow from one attempt to the next. The developer can delete the fixed pause and adjust `max_retries` if more attempts are wanted.